**Do I need to study the thinking rules before adding compaction?**

*Honestly a bit lost. I'm adding compaction on demand to a Claude API app and keep seeing warnings about preserved thinking. My loop summarizes everything and waits for the result.*

With that loop you can skip them. The interaction between compaction on demand (beta) and preserved thinking needs attention only when both of these are true:

1. You send thinking blocks back on a model with preserved thinking.
2. You keep recent turns word for word, or you compact in the background while work continues.

Your loop summarizes the whole conversation while the app waits, so the second condition isn't met. Revisit the rules if you later adopt either option and the first condition holds, because kept turns retain their thinking only under specific conditions.